**Glossary: the limits that govern advisor output**

These terms apply to the advisor tool (type `advisor_20260301`, beta header `advisor-tool-2026-03-01`) in the Claude Messages API. The tool lets a lower-cost executor model consult a more capable advisor model while it generates.

**Top-level `max_tokens`.** A request field that places no bound on what the advisor writes. Advisor output, the largest part of the advisor's cost, needs its own control.

**Tool-level `max_tokens` (hard ceiling).** A field on the advisor tool definition that limits thinking and text together for one advisor call. Values start at 1024, and a value above the advisor model's own output cap is rejected with a 400 error. Two consults in one request each receive the whole amount. Managed Agents has no such option.

**Remaining-token budget.** The figure that the server passes to a capped advisor so that it can shape its answer to fit. The ceiling is therefore more than a cutoff: on Anthropic's hard reasoning benchmark, about 0% of calls were truncated at 2048 and about 10% at 1024.

**Length request (soft limit).** A user-message line asking the advisor for brevity. The advisor may overshoot, so request roughly 80 percent of the real ceiling. It encourages short advice without risking a cut in mid-thought, but only the hard ceiling guarantees a cost or latency bound. The two can be combined.

**Consult frequency.** How often the executor calls the advisor. In Anthropic's testing the length request raised it, yet total cost fell because each consult was shorter.

**Timing guidance.** System prompt text about when to consult: Anthropic's suggested coding-task prompt, or the alternative block for Claude Haiku 4.5 on coding workloads. Paired with the length request, it gives the strongest cost-versus-quality tradeoff.